Spy Brands is the part of the QuickDesign CLI (@quickdesign/cli) that queries a competitor ad library. It covers three kinds of lookups: the ads of one brand, cross-brand winners and this-week trends. The README's quickstart searches for a brand by name and then lists ads by brand ID:

```bash
quickdesign spy brands --search "Kizik" --human
quickdesign spy brand-ads <brand-id> --status active --sort most_impressions --limit 5
```